Marek's chat application attaches user comments to individual messages by their IDs. When a user branches a conversation, he wants those comments to keep pointing at the right messages, and he wants the helper agents' histories to come along.

Two alpha functions in the TypeScript Agent SDK fit, and both require Agent SDK v0.3.354 or later. A fork is a copy of a session's transcript that lets the conversation go in another direction while the original stays unchanged.

`copyTranscriptForFork()` copies a session's transcript for a fork into a writable stream that the application passes in. Marek uses it in place of `forkSession()` because it keeps each message's UUID.

`copySubagentsForFork()` handles the second wish. It copies subagent transcripts from a session to its fork.